Four `TODO: what default?` comments remain in the upload and prompt checker that a developer is finishing for a real estate listings site. Each marks a place where a payload from Anthropic might hold a value that the code has never seen. His placeholder raises an exception.

Inference hooks (Claude Enterprise only) define the substitution that an AI security server makes in each case:

| Unrecognized item | Treat it as |
| --- | --- |
| `type` of a `content` object | `not_sent` |
| `type` of a `sensitivity_labels` object | `not_checked` |
| `source.client` value | `null` |
| `reason` value | `null` |

Mapping unknowns onto these values lets the existing rules run and produce a verdict. The two object fallbacks are easy to swap: `not_checked` belongs to `sensitivity_labels`, and `not_sent` belongs to `content`. The exceptions should go, because a request is never rejected for holding something unrecognized.